Work that takes several steps and crosses browser tabs can be given to Claude as a single task, and the conversation about it does not have to stay in the browser. Anthropic says the user can continue it in three places: the desktop app, the mobile app, and the web app. The product that offers this is Claude in Chrome, which is available on every paid plan.